Administrators who deploy Claude Desktop with a third-party provider got a way to hand out plugins to Linux computers on 2026-12-04, in v18.35363.2. Read-only folders were covered as well: organization plugins that have them started installing on Linux and macOS too. The Linux method was to put each organization plugin where the app looks for it, in `/etc/claude-desktop/org-plugins`.